# Specification: connection settings for a multi-platform Safety Cases client

This specification describes an internal client for the Safety Cases API, the beta part of the Compliance API through which an organization's tools find, read, and answer Safety Cases sent by Anthropic. The client supports all three platforms that offer the API, and the Compliance API must be on for each deployment.

## Base URL

| Platform | Setting |
| --- | --- |
| Claude Platform | `https://api.anthropic.com`, with Claude API credentials |
| Claude Platform on AWS | The base URL of any region |
| Claude Models on Google Cloud (Anthropic managed) | The base URL without the workspace, followed by the API path, such as `/v1/compliance/review/cases` |

The AWS configuration holds a single region's URL. No loop over regions is required, because each regional base URL returns the Safety Cases of every region.

## Identity

1. On AWS, the client authenticates with AWS credentials. Its IAM principal is allowed the IAM actions for Safety Cases and, in addition, the two AWS STS actions that every caller needs. The `anthropic-workspace-id` header isn't needed.
2. On Google Cloud, the client authenticates with Google Cloud credentials. Its identity holds the permissions for Safety Cases, which are included in `roles/claude.admin`.
3. The AWS Safety Case actions and the Google Cloud Safety Case permissions both span every workspace, so they go to a limited set of identities.

## Headers

The client sends `anthropic-version` on every request, on every platform.

## Startup check

At launch, the client lists Safety Cases. It treats HTTP 200 as confirmation that the caller can list them and does not report an empty list as a failure.